# Reviewer's Checklist: Length, Density and Conditional Content

Anthropic's anthropics/financial-services repository states that its agents draft analyst work product for review by a qualified professional. These checks compare a draft initiation report with the template in the initiating-coverage skill of the equity-research plugin.

**Length in "Company 101" (pages 8-19)**
- [ ] Company History runs 2-3 pages.
- [ ] Management & Ownership runs 2 pages.
- [ ] Core Technology/Products runs 2-3 pages.
- [ ] Customers & Distribution runs 2-3 pages.

**Governance and ownership**
- [ ] The entity type is named (C-Corp, PBC, etc.).
- [ ] Board composition and special governance features are described.
- [ ] A governance diagram is present if applicable.
- [ ] If ownership is disclosed, the draft covers major shareholders and ownership %, strategic investors, employee ownership and insider ownership trends. The template asks for this part only when it is disclosed.

**Customer base**
- [ ] A total customer number is given.
- [ ] Customers are divided into segments: Enterprise, Mid-Market and SMB (small and medium business).
- [ ] A geographic breakdown and case studies or testimonials are included.

**Go-to-market strategy**
- [ ] Sales channels and key distribution partnerships are identified.
- [ ] The sales cycle and customer acquisition cost (CAC) are addressed.
- [ ] Marketing strategy is covered.

**Density in Financial Analysis & Performance (pages 21-24)**
- [ ] The section contains 5-7 charts, interspersed with financial tables.
- [ ] Each page has multiple elements, specifically a table plus 1-2 charts, in keeping with the template's instruction that these pages be very dense.